`./gradlew build` is the setup command for the anthropics/anthropic-sdk-java repository, which holds the Anthropic SDK for Java. The repository uses Gradle as its build tool, and this one command does two jobs: it installs all the required dependencies, and it builds the project.

```sh
$ ./gradlew build
```